Meeting minutes for homeowners' associations are produced by a small service whose prompt has been edited nearly every week since launch, always against an OpenAI model. The owner plans to change the base URL, key and model name, run the same prompt on Claude, and pick a winner by Friday.

Anthropic's OpenAI SDK compatibility layer is intended for this sort of comparison, but the prompt's history can affect output quality. A prompt that has been adjusted extensively is likely to be well-tuned to OpenAI specifically. It is worth considering a rework for Claude, using Anthropic's Prompting best practices guide, before judging the minutes. During the rework, the owner should remember that the layer joins all `system` and `developer` messages into one top-level `system` field placed ahead of every message.